The Meeting SDK Electron runbook in the partner-built Zoom plugin (Anthropic's knowledge-work-plugins repository) defines a four-step lifecycle order for developers to confirm:

1. Initialize the SDK and register event handlers.
2. Authenticate the SDK session/token.
3. Join or start the meeting or webinar with role-appropriate credentials.
4. Handle in-meeting events and network/media state updates.

This check is the runbook's third section, titled "Confirm Lifecycle Order."